A systems integrator is documenting which actions an AI assistant can take in her client's desk reservation system. She needs the exact names of the operations for searching, checking, reserving and releasing a seat.

The client uses Robin, a workplace platform, and the Robin (Workplace) listing in the Claude marketplace names the integration's tools. Each listed name starts with the prefix `graphql-mcp-server-`. The desk-booking tools include these four:

```
graphql-mcp-server-find-available-desks
graphql-mcp-server-check-desk-availability
graphql-mcp-server-book-desk
graphql-mcp-server-end-or-cancel-desk-reservation
```

The names line up with desk-booking features that the listing describes: finding a free desk on any floor for a day or time window, checking whether specific desks can be booked, booking a desk, and cancelling a booking. Her documentation should copy each name with its full prefix.